How can an action stay gated when the user has already said "go ahead"? With a Claude Opus 5.6 agent, the answer has two layers. The first is to spell out the approval requirement as a rule in the system prompt. The second applies when the requirement can never be skipped: because a prompt is no guarantee, the application itself should enforce the rule too. An explicit system prompt rule backed by application-level enforcement is the recommended way to handle mandatory approvals.